Three disposable resources are open while a C# program writes a Claude Files API file to `output.csv`: the HTTP response, the stream read from it, and the local file. Each one gets a `using` or `await using` declaration so that it is disposed. Setup is small, just the `System.IO` and `Anthropic` namespaces and a new `AnthropicClient` from SDK 12.41.0 or later, with no beta header. The chain runs from `client.Files.Download` through `ReadAsStream()` to `CopyToAsync`.

```csharp
using System.IO;
using Anthropic;

AnthropicClient client = new();

using var download = await client.Files.Download("file_011CNha8iCJcU1wXNR6q4V8w"); // response
await using Stream body = await download.ReadAsStream();                           // content
await using FileStream target = File.Create("output.csv");                         // local file
await body.CopyToAsync(target);
```